Whether you keep your data in a self-hosted Claude Managed Agents rollback depends on one question: can the old release run on the database that the upgrade migrated? There is no way to undo the migration. If the old release accepts the database, all records survive, and the method is a redeploy. If it refuses, anything written after your backup began is gone, and the method is a restore from that backup.